Claude Managed Agents includes vision, the ability to take images as input, with the status Available for all Claude models on four platforms. They are the Claude API, Claude Platform on AWS, Claude Models on Google Cloud (Anthropic managed), and Amazon Bedrock. One of the four carries a condition: on Amazon Bedrock, Managed Agents takes base64 sources only, so images there are embedded as encoded data and cannot be referenced by URL or by Files API `file_id`.